# Design Note: A Skill Publishing Job on Google Cloud (Anthropic Managed)

**Purpose.** This job uploads our team's Skills through the Create Skill endpoint on Google Cloud (Anthropic managed) and records the result.

**Request.** The call is a multipart POST. Our project and workspace IDs are segments of the URL, the location segment is `global`, and the path ends in `/invoke/v1/skills`. The bearer token is printed by `gcloud` at run time.

```bash
curl https://claude.googleapis.com/v1/projects/$ANTHROPIC_GOOGLE_CLOUD_PROJECT/locations/global/workspaces/$ANTHROPIC_GOOGLE_CLOUD_WORKSPACE_ID/invoke/v1/skills \
    -H 'Content-Type: multipart/form-data' \
    -H 'anthropic-version: 2026-10-21' \
    -H "Authorization: Bearer $(gcloud auth application-default print-access-token)" \
    -F 'files[]=@/path/to/file'
```

**Error handling.** The job branches on `error.details.error_code` in the response body. Create Skill defines five codes with HTTP status 400 (`storage_quota_exceeded`, `organization_on_hold`, `cmek_key_disabled`, `cmek_key_network_blocked` and `claude_code_key_creator_not_member`) and one with status 503 (`cmek_context_unavailable`). The general HTTP errors can occur as well, so the handler has a default branch that logs the status and body.

For `storage_quota_exceeded`, the job stops and notifies an owner. This code signals that the organization's file storage quota is exhausted, and the fix is to delete files to free space before the upload is tried again. The owner restarts the job after the cleanup.

**Recording origin.** The returned Skill object carries `source`, an object whose `type` names the Skill's origin, and we save that value beside each Skill. Our records allow all four values. A `"custom"` Skill was authored by the platform user and is private to that user's workspace. An `"anthropic"` Skill is published by Anthropic, shared and read-only. The value `"anthropic_example"` marks a sample Skill that Anthropic published, and `"plugin"` marks a Skill resolved from an installed plugin.